Tomás, an accounting student, wants to try a tutorial that has Claude build finance spreadsheets and slides. His laptop has a Python installation from an older course, and he is unsure what needs to be in place before he runs the first cell.

For the Claude Cookbook notebook "Claude Skills for financial applications" (October 15, 2025), three things are required: a configured Anthropic API key, version 2.0.0 or later of the Anthropic SDK for Python, and an activated virtual environment. An SDK release older than 2.0.0 left over from earlier work does not meet the requirement. With the environment active, he installs the dependencies:

```
pip install -r requirements.txt
```

The notebook also builds on Notebook 1, Introduction to Skills. If Tomás has not done that one, he completes its setup, verifies his environment with its test cells, and confirms that he can create and download files.